An evaluation dashboard tracks how a research assistant performed on five Claude Opus 4.x versions. Its developer wants a "read more" link beside each version, pointing to Anthropic's detailed write-up for that exact model.

System cards fit this purpose: they are Anthropic's detailed documentation of Claude models, and each of these five versions has an individual card.

- Claude Opus 4.8: https://www.anthropic.com/claude-opus-4-8-system-card
- Claude Opus 4.7: https://www.anthropic.com/claude-opus-4-7-system-card
- Claude Opus 4.6: https://www.anthropic.com/claude-opus-4-6-system-card
- Claude Opus 4.5: https://www.anthropic.com/claude-opus-4-5-system-card
- Claude Opus 4.1: https://www.anthropic.com/claude-opus-4-1-system-card

These five URLs share one form, with the dot in the version written as a hyphen. The dashboard can map each version to its own address. The pattern does not extend to every Claude model: Claude Opus 5.6, for example, shares a card with Claude Sonnet 5.6.